Downloading the content of one published version of an Artifact through the Claude Compliance API takes an Artifact ID and a version ID:

```
GET /v1/compliance/apps/code/artifacts/{artifact_id}/versions/{version_id}
```

The listing endpoint, `GET /v1/compliance/apps/code/artifacts`, supplies those identifiers but no content. For each version it gives just an `id`, a `created_at` publish time and a `name`. History is limited to about the 20 latest published versions, as earlier ones are not retained. This metadata sits in the Artifact's `versions` array, which Claude Docs and Claude Sheets leave empty.